Professor Alvarez runs both a housing practice and a criminal defense practice. She wants the AI to give students more help in one and less in the other, and she has so far written instructions for only one.

The `memo` skill in the legal-clinic plugin of Anthropic's anthropics/claude-for-legal repository, which scaffolds case analysis memos, handles this with a pedagogy check. It tells Claude to read the supervisor guide for the practice area:

```
~/.claude/plugins/config/claude-for-legal/legal-clinic/guides/<practice-area>.md
```

Claude then checks the guide's `pedagogy_posture` setting, which controls how much of the work goes to the student. The value can be `guide`, `assist` or `teach`. Since guides are kept per practice area, she can choose a different posture for each. If no guide exists, or a guide exists but sets no posture, the skill uses `guide`.